The platform lead at an online retailer is preparing to put an AI feature in front of heavy holiday traffic. He wants higher request limits agreed in advance, his accounts department wants a monthly bill, and his team would welcome guidance during launch.

On Claude Platform, Anthropic's offering for building products on the Claude API, these requests fall under extra support, and the way to get it is to contact Anthropic's sales team. Through sales, customers can get Anthropic-supported onboarding, custom rate limits, billing via monthly invoices, prompting support and deployment support. This differs from the build-on-your-own route, which offers automatically increasing rate limits, pay-as-you-go pricing and self-serve deployment through the Claude Console.